**Q: Is Emergent simply buying API access, or does it work with Anthropic on anything? I'd love to know what flows back the other way.**

The two companies were collaborating at the time of Anthropic's case study on Emergent, the platform of autonomous coding agents built with Claude. Four areas are named: production performance benchmarking, multi-agent orchestration patterns, long-context optimization and real-world reliability metrics. What flows back is data. Emergent's testing and evaluation data helps Anthropic understand production applications, while model improvements directly enhance the capabilities of Emergent's platform, according to the case study.